`values` is an optional field of a usage tag (beta) in the `usageTags` setting of Claude Desktop on 3P. It lists the choices that users pick from when they fill in the tag, up to 1,000 values of up to 80 characters each. A tag without `values` accepts any text that users type.

```json
{"name": "team", "values": ["Audit", "Tax"]}
```

With Claude Desktop 20.10192.0 or later, administrators can type the values in the in-app configuration window, one per line, or load them from a file with **Import CSV**.